**Limiting what a job that calls Claude can reach and do**

Outbound traffic from a job is filtered when it uses `runs-on: ubuntu-24.04-firewall`, a GitHub-hosted egress-firewall runner. Beyond the hosts that GitHub's firewall permits by default, the reachable ones are listed in `.github/egress-firewall.yaml`, where `mode: enforce` causes everything else to be blocked. On the tool side, `--permission-mode auto` goes into `claude_args` for each step running the Claude Code action. Runner, allow list and auto permission mode are the three protections that the CLAUDE.md of anthropics/claude-code-action tells contributors to keep on its workflow jobs that call Claude.